A short outage and a refused permission both stop a Claude Tag session from starting in Slack, and the wording tells them apart. When the service that runs sessions is down for a moment, trying again resolves it, and Claude posts "Claude is having trouble starting sessions right now. Try again in a minute." When a permission check blocks the start, Claude identifies the failing check if it knows which one it was, and otherwise says "You don't have permission to start a session here."